**Why the extra wrapper around every field in `anthropic-java`?**

*Experienced Java dev here. A plain `T` per field would be leaner than `JsonField<T>`. What does the wrapper actually buy?*

Three capabilities. First, the Anthropic Java SDK can represent a field that is absent separately from one that is explicitly set to null. Second, it can validate a Claude API response against the expected shape lazily. Third, the wrapper supports undocumented API functionality, which fits the SDK's broader aim of letting you work with parts of the API that are undocumented or not yet supported by its types. Those three benefits are why fields are typed `JsonField<T>` instead of bare `T`.